An agency builds a research assistant on Claude Fable 5.2, then hands it to the client, who runs it under a separate, unlinked account. The handoff includes saved conversations, complete with the thinking blocks that hold the model's reasoning. The client resumes a few of them, and every request succeeds.

The saved reasoning never reached the model, though. Thinking blocks produced by Claude Fable 5.2 and Claude Mythos 5.2 are account-bound: they work in the account that produced them, or in an account linked to that one, and nowhere else. When a different account sends such a block, the API removes it before the model receives it and lets the request succeed.

To keep the earlier reasoning in play, those conversations have to continue from the agency's account or an account linked to it.